**Padding of images in the Claude API**

Padding is the step in which Claude extends an image on its bottom and right edges up to the next multiple of 28 pixels. Claude performs it automatically, so an image you have already resized to fit the model's limits should be sent without any padding of your own. The coordinate origin `(0, 0)` remains at the top-left corner, because padding does not move it.